Admin API calls made with an Admin API key show up in the Claude Compliance API's Activity Feed under activity types other than `compliance_api_accessed`. A query that passes `activity_types[]=compliance_api_accessed` therefore skips them. Drop that parameter, then keep the activities that meet both conditions:

```
actor.type == "admin_api_key_actor"
actor.admin_api_key_id == <the key's admin_api_key_id>
```

Use the correct ID for the comparison: its prefix is different from the prefix of the same key's `api_key_id`.